**Q: Loading labeled contacts into TRES via the TRES Finance plugin for Claude Code: CSV works as well as Excel, yes? Which columns?**

Yes, the `tres-import-contacts` skill accepts either a CSV or an XLSX file. The file uses three headers:

- Contact Name
- Contact Address
- Contact Tag

The skill parses the file, validates the rows and previews the imports. It then applies `setCustomAccountName` / `setCustomAccountNameLabelTags` in batches rather than all at once. While doing so it reports progress and failures, so the import into TRES tells you how far it has gotten and what didn't go through.